**I administer Claude tooling for a team. Is there any way to fix the effort level so individuals can't change it?**

Yes, the setting is called `lockedEffortLevel`. Claude Agent SDK for TypeScript 0.3.340 added it to the `Settings` type. It is a managed setting for an effort level that people can't change.

Because it is a managed setting, it belongs in your managed settings. If you work with the `Settings` type in TypeScript and `lockedEffortLevel` isn't recognized as a key, confirm that the SDK version in your project is 0.3.340 or newer.